Sofia writes a note-summarizing server on the Model Context Protocol (MCP). She heard that clients might pull in other servers' tools while handling her server's model requests, and she wanted a way to say whether that was welcome.

SEP-1577, Sampling With Tools, created 2025-09-30, floated a hypothetical switch, assuming servers were to be given such control:

```
CreateMessageRequest.params.allowImplicitToolCalls = "none" | "thisServer" | "allServers"
```

The SEP suggested that letting clients make these calls might resemble what `includeContext` set to thisServer or allServers was meant to do. The parameter was out of scope and not part of what SEP-1577 added to `sampling/createMessage`, so Sofia should not send it expecting an effect. The SEP also flagged cross-server tool calls as carrying high potential for privacy leaks or abuse.